**Questions and answers: printing an agent's reply from a Managed Agents session (TypeScript SDK)**

*How does my program see what the agent says?*
Claude Managed Agents, reached through `client.beta` in `@anthropic-ai/sdk`, delivers a session's activity as server-sent events (SSE). Await `client.beta.sessions.events.stream(session.id)`, loop over the result with `for await`, and branch on `event.type`.

*Should I send my prompt first?*
No. A stream carries only the events that happen after it has opened, so anything emitted earlier is absent from it. Open the stream, then send the `user.message`.

*Where is the text?*
It is inside `agent.message` events. Each one has a `content` list of blocks, and the blocks whose `type` is `"text"` hold the words in `block.text`.

*When do I stop reading?*
Stop on `session.status_terminated`, or on `session.status_idle` when `event.stop_reason.type` is anything except `requires_action`. That one value means that the session is waiting on your client, so leaving the loop at that point would be premature.

```typescript
const stream = await client.beta.sessions.events.stream(session.id);
await client.beta.sessions.events.send(session.id, {
  events: [{ type: "user.message", content: [{ type: "text", text: "Summarize the changelog" }] }],
});

loop: for await (const event of stream) {
  switch (event.type) {
    case "agent.message":
      for (const block of event.content) {
        if (block.type === "text") process.stdout.write(block.text);
      }
      break;
    case "session.status_idle":
      if (event.stop_reason.type !== "requires_action") break loop;
      break;
    case "session.status_terminated":
      break loop;
  }
}
```

*Is this snippet complete?*
It covers reading text and ending the turn. A real client also answers tool calls that pause for a decision, and it reconnects if the stream drops before a turn-ending status arrives.